`bootstrapOidc` and `inferenceGatewayOidc` are examples of Claude Desktop keys for a separate sign-in provider. They do not work with Claude for Government, because the app cannot be connected directly to an agency's identity provider. An administrator building a fleet profile should leave these keys, and others of the same kind, unset. Sign-in instead begins at the Claude for Government host named in `bootstrapUrl`, which sends the user's browser to the sign-in service and on to the agency's identity provider.